Olumide maintains data scripts on a Windows laptop, and his colleague works on a Mac. Both want to try the Python spreadsheet generators that come with Anthropic's sample desktop app, with the packages kept apart from their other projects.

In the Claude Agent SDK Excel Demo, those scripts are in the `agent/` directory and need Python 3.9+. The setup creates a virtual environment, which is an isolated Python installation for one project, and installs the requirements into it. Starting from the `excel-demo` folder:

```bash
cd agent
python -m venv .venv
source .venv/bin/activate
pip install -r requirements.txt
```

Olumide changes one line on Windows, activating the environment with `.venv\Scripts\activate` in place of the `source` command. After that, both can run examples such as `python create_budget_tracker.py`. The Excel Demo is intended for local development only, not for production or use at scale.